`MissingRequiredClientCapabilityError`, code `-32021`, is the error a Model Context Protocol (MCP) 2026-07-28 server MUST return when processing a request requires a capability that the client did not include in `io.modelcontextprotocol/clientCapabilities`, the key in the request's `_meta` metadata where clients declare capabilities. Its `data.requiredCapabilities` field lists the missing capabilities. On HTTP, the response status MUST be `400 Bad Request`. The error enforces a general rule: a server MUST NOT rely on capabilities the client has not declared.